**What does `incomplete: true` on `content_block_stop` mean?**

*Turned on Resumable Messages and saw this flag on a tool block. I normally parse the tool JSON at every stop event. Still safe?*

Not for that block. When a streaming Claude Messages API request enables Resumable Messages, which are in beta, a `content_block_stop` event can have `incomplete: true`. The flag marks a block that isn't part of the final Message `content`.

Two habits need a check for it. With a tool block, skip parsing the tool input you accumulated. With a thinking block, don't wait for its thinking signature. Look for `incomplete: true` on the stop event before finalizing any block, and leave flagged blocks out of the `content` that you assemble.